The MuleSoft MCP server, listed as a plugin in the Claude marketplace, is described in its listing as providing governed access to an organization's entire IT landscape. The listing defines that landscape as four kinds of assets: APIs, agents, MCP (Model Context Protocol) servers and LLMs (large language models). The stated purpose of this governed access is "to accelerate production ready AI, at scale."